A human resources assistant at a hotel has six new hires starting Monday. She has added a quiz-building plugin to Claude and is now looking at an empty message box, unsure how to phrase her first request.

The Kahoot! plugin's listing in the Claude marketplace suggests onboarding prompts, which are sample requests for getting started. A kahoot is the multiple-choice activity that the plugin generates. The five prompts are:

- "Turn my study notes into a kahoot I can practice with"
- "Make a 10-question game from this article"
- "Create a quick knowledge check for my team"
- "Build an onboarding kahoot for new employees"
- "Create an icebreaker game for a team meeting"

The fourth prompt matches her task word for word. For the group's first meeting, the fifth one asks for an icebreaker game.